The first design sketch for a furniture maker's asset library had a single box labeled "fetch all attachments from claude.ai." Its developer has to replace that box with two stages, because the Compliance API for Claude Enterprise doesn't list chat files, generated files or chat artifacts independently.

Stage one gathers IDs. List chats pages through chat metadata, and Get chat messages returns each message with three arrays, any of which can be `null`: `files` (attachments), `generated_files` (files Claude created through tool use) and `artifacts` (versioned documents). Uploads made at the project level come from the project attachments endpoint instead.

Stage two downloads each item by ID, using `version_id` for artifacts. One exception stands apart: the artifacts that List code artifacts returns, such as Claude Docs documents, do have a listing of their own.